A game studio has an agent that analyzes unreleased level files and runs shell commands on them. During setup, the developer left network access wide open. Now they realize that one command could upload a level file to any server on the internet.

Claude Managed Agents (beta) treats this as a distinct risk: an open network lets data out. The typical case is a `bash` command that posts a file to an outside host.

There are two controls. Limited networking restricts the environment to hosts you allow, and environment networking is one of the limits on `bash` and the file tools, which run in the sandbox. The `web_fetch` domain list covers the `web_fetch` tool, which runs on Anthropic's servers instead. The studio should use both: limit the environment's allowed hosts, and restrict the `web_fetch` domain list to the sites the agent needs.